Actor-level data in the Claude Code Analytics API isn't limited to one record per actor per day. The actor, meaning the user or API key behind the activity, gets a separate record for every combination of four values: `terminal_type`, `customer_type`, `subscription_type` and `is_remote`. To get an actor's totals for the day, add up all of that actor's records.